The SonarQube plugin for Claude, according to its maker SonarSource, applies the quality standards that already govern developer-written code to every line of code Claude produces. SonarSource lists what those standards consist of: 7,500+ rules, secrets scanning, agentic analysis and quality gates, across 40+ languages. Agentic Analysis carries its own condition: it needs SonarQube Cloud with those features enabled in the organization's admin settings.